In a homework helper, a student types a question and then attaches a photo of a worksheet. The developer copies that order into the Claude API request, with the question first and the picture last, and wonders whether order matters.

With Claude's vision feature, on supported models such as `claude-opus-5-6`, results are best when images precede text. The effect parallels text prompts, where putting long documents ahead of the query improves results. Pictures that follow the text or are mixed in with it still perform well, so image-then-text is a preference to apply where the use case permits.

Here the app can simply reorder the user message's `content` list. In Python, `image1_data` is the base64-encoded worksheet:

```python
"content": [
    {
        "type": "image",
        "source": {
            "type": "base64",
            "media_type": "image/png",
            "data": image1_data,
        },
    },
    {"type": "text", "text": "Explain the first problem."},
]
```